A travel company's Claude usage is scattered: a booking helper in one cloud, an analytics job in another, and several teams with their own organizations. The platform developer applying for Anthropic's approval has no single list of it all.

The Enterprise Frontier Safeguards (EFS, in beta) application asks for that inventory, and cloud admins are the people who have it. He collects the IDs of the company's other Claude organizations, AWS accounts, Google Cloud projects, and Azure subscriptions that use Claude. For Google Cloud, the application takes project numbers.

The product team answers the rest. The application asks whether people outside the company use a product built on Claude and whether they can prompt the model. It also wants a link to the product with a short description, which here means the booking helper that travelers use.